`prober.diagnoseVideo` performs the video test in the Diagnostic Page Pattern example for the Zoom Probe SDK, found in the Zoom plugin for Claude. Its first argument identifies the camera by `cameraId`, and its second sets `rendererType` to 2 with `videoCanvas` as the `target`. The example's notes include a warning that "`rendererType` target requirements must match chosen renderer."

```javascript
const videoResult = await prober.diagnoseVideo(
  { video: { deviceId: cameraId } },
  { rendererType: 2, target: videoCanvas }
);
```